**Why some Claude Code features are off in a HIPAA-enabled organization**

Developers in a Claude for Enterprise organization with HIPAA enabled may find that certain Claude Code features are turned off and that others start out off by default. This behavior comes from Claude Code's HIPAA configuration. Eligibility depends on how a session connects: one that is routed through a gateway, whether a Claude apps gateway or another LLM gateway, doesn't qualify for it.